Six tasks on the Elastic stack each have a matching skill in the Elastic plugin for Claude. Onboarding an Elastic Cloud organization is handled by cloud-onboarding, and operating cloud infrastructure by cloud-provisioning. Managing ML anomaly detection jobs falls to elasticsearch-anomaly-detection, while explaining their scores falls to elasticsearch-anomaly-detection-explainer. Diagnosing a non-green cluster is the job of elasticsearch-cluster-health, and writing and running ES|QL queries is the job of elasticsearch-esql.